401 `authentication_error` is the Claude API's Unauthorized response, and it is not retryable. The API returns it when the `x-api-key` or `Authorization` header that carries the credential is missing from the request, when the API key has an invalid format, or when the API key has been revoked or deleted.